**What values can `enforcement_status` have on a Claude API user profile, and what should my code do with one it doesn't recognize?**

The field summarizes the profile's open enforcement actions, meaning the restrictions and bans that Anthropic has opened on it. It is `banned` while a ban is open, `restricted` while any other action is open, and `unrestricted` when none is. Treat any other value as `restricted`. A small Python helper captures the rule:

```python
def effective_status(enforcement_status):
    if enforcement_status in ("banned", "unrestricted"):
        return enforcement_status
    return "restricted"
```

A missing field is a separate matter. Responses leave out `enforcement_status` when the request's `anthropic-beta` header has `user-profiles-2026-09-04` or an earlier user profiles beta, and removing that beta gets you the field.